# Long non-streaming requests in the Anthropic TypeScript SDK

A non-streaming call to the Claude Messages API keeps a connection open and silent while Claude generates its answer. Some networks might drop a connection that sits idle for a certain period, and the request can then fail or time out with no response from Anthropic. A large `max_tokens` value without streaming should be avoided for that reason.

The Anthropic TypeScript SDK (`@anthropic-ai/sdk`) guards against this before anything is sent. It reads `max_tokens` and estimates how long the non-streaming request could run. Any value greater than 21,333 produces an estimate above 10 minutes, and in that case the SDK throws an `AnthropicError` and never sends the request.

There are three ways past the check, and they are not equally good.

1. **Streaming** is the recommended one. An application that wants the finished message calls `client.messages.stream()` and then `finalMessage()`. An application that wants to process the events itself passes `stream: true`.
2. **A smaller `max_tokens`**, 21,333 or less, stays within the limit.
3. **A `timeout` value**, set on the client or on the single request, switches the check off whatever the number is. This option is meant only for cases where neither streaming nor a lower `max_tokens` is possible.

The recommended path looks like this:

```typescript
import Anthropic from "@anthropic-ai/sdk";

const client = new Anthropic();

const stream = client.messages.stream({
  max_tokens: 30000,
  messages: [{ role: "user", content: "Write a detailed migration plan." }],
  model: "claude-opus-5-6"
});
const message = await stream.finalMessage();
```

The same parameters sent through a non-streaming `client.messages.create()` call, with no `timeout` configured, would be refused because 30,000 is greater than 21,333.